**`id` as the deduplication key in remote session polls**

`id` is the field to deduplicate on when polling the Claude Compliance API's remote session list (Claude Enterprise) with `order_by=updated_at`. Overlapping runs repeat sessions, and a single run can too if a session is active meanwhile. Keep the latest entry and fetch the transcript again, even when `updated_at` looks unchanged; then deduplicate the messages on their own `id`. Page through by following `next_page` until it is `null`, sending identical parameters on every page.